**A user sees "Sign in again"**

*One of my colleagues was using Claude Desktop happily with her Google account, and this morning it says "Sign in again". Why, and what should I tell her to do?*

Tell her to click the prompt. Claude Desktop on 3P with Google Cloud's Agent Platform (formerly Vertex AI) shows **Sign in again** when the refresh token stored by in-app Google sign-in has been revoked or has expired. Clicking it reopens the Google consent flow in her browser. Revocation happens, for example, when a user removes the app on their Google Account's third-party connections page. Expiry recurs if your Google Workspace or Cloud Identity organization enforces a **Google Cloud session length** of a few hours or less, because the refresh token is subject to that policy.